`GenerateSineWave` is a helper in the Zoom plugin's `VirtualMic` example for the Windows Video SDK. It fills a buffer with 16-bit samples computed as `amplitude * sin(2π * frequency * t)`, using an amplitude of 16000, about 50% volume. A static `phase` counter grows by the chunk's sample count, so the tone carries on from one chunk to the next.

```cpp
static int phase = 0;
const double amplitude = 16000;  // ~50% volume
for (int i = 0; i < samples; i++) {
    double t = (double)(phase + i) / SAMPLE_RATE;
    double value = amplitude * sin(twoPi * frequency * t);
    samples16[i] = (short)value;
}
phase += samples;
```